A data entry team lead watches Claude move through a long list of rows in a legacy desktop program. Getting to a row fifteen lines down could mean fifteen separate calls, and she asks whether one call can press the same arrow many times.

It can. In the Claude Messages API, `ComputerKeyInput`, the input of the `computer` toolset's `key` action, takes a `text` string naming the key or key combination to press. It also takes `repeat`, an optional number that may be null, giving how many times to repeat the key press. The default is 1, the minimum is 1 and the maximum is 100.

```json
{ "text": "Down", "repeat": 15 }
```

That input presses Down fifteen times. Leaving `repeat` out gives the default of 1. Values such as 0 or 150 fall outside the allowed range.